**`environment_id` in `client.beta.sessions.create` (Python SDK)**

The `environment_id` argument points a new Claude Managed Agents (beta) session at an environment. When that environment is self-hosted, the session waits in its queue until a worker, the process on your infrastructure that runs tool calls, claims it. With no worker connected, the session remains queued and does not fail. A task is then sent as a `user.message` event:

```python
import anthropic

client = anthropic.Anthropic()

session = client.beta.sessions.create(
    agent=agent_id,
    environment_id=environment_id,
)

client.beta.sessions.events.send(
    session.id,
    events=[
        {
            "type": "user.message",
            "content": [
                {"type": "text", "text": "List the files in your working directory."},
            ],
        },
    ],
)
```